**Q: I set a region for my agent's inference, then updated the model settings without repeating it, and now it's gone. Bug?**

That is the specified behavior. In the Claude API's Managed Agents beta, `inference_geo` is the optional field in an agent's `model` configuration object that sets the geographic region for model inference. On update, `model` is replaced as a whole object, so leaving `inference_geo` out clears it. To keep the region, include the field again whenever an update sends `model`.

Once it is unset, whether it was cleared or never given at creation with `POST /v1/agents`, requests fall through to the workspace's `default_inference_geo`. The `effort` field in the same object is treated differently: omitting it on update leaves its stored value unchanged.